Attaching roles to an RBAC (role-based access control) Group happens in the admin settings, and the API behind the Anthropic Terraform provider's group listing exposes those attachments as read-only. A Terraform configuration can still see which roles a group has. The IDs of the attached RBAC Roles arrive as a list of strings in `role_ids`, an attribute of each entry returned by the `anthropic_rbac_groups` data source.